**Q: Our Bedrock agent, managed through Anthropic's Terraform provider, has a few custom tools, and some of them return links. Can I pick which of those tools feed URLs to `web_fetch`?**

You can, with `client_tool_results` under `tools.agent_toolset_20260401.configs.web_fetch.url_sources` in the `anthropic_beta_bedrock_agent` resource. It sets which custom tools' results contribute URLs that `web_fetch` may fetch. The choices are "all", which is the default, "none", or a list. An `only` list names the custom tools whose results count, and an `except` list names the ones whose results are left out. One rule applies to both lists: each name must be a custom tool in the same `tools` array. To stop every custom tool from contributing URLs:

```terraform
url_sources = { client_tool_results = { none = {} } }
```